"Where did the assignment go?" A developer of a comic-lettering tool opens the event stream of the helper that places speech balloons and searches for a "sent" message containing the lead agent's instructions. Nothing matches.

The filter points the wrong way. In Claude Managed Agents (beta), every agent in a multiagent session has its own session thread, and the two message events are named relative to the thread whose stream you are reading. `agent.thread_message_received` means a message arrived on this thread from another thread. `agent.thread_message_sent` means this thread sent one.

On the primary thread, `/v1/sessions/{session_id}/events/stream`, the delegation is therefore an `agent.thread_message_sent` event. On the child's own stream, `/v1/sessions/{session_id}/threads/{thread_id}/stream`, the delegated task arrives as `agent.thread_message_received`. Filtering the lettering helper's stream for that type finds the instructions.